**Decision guide: where to open a large workbook for Claude for M365**

Claude for M365 works in Excel on the web and in Excel on the desktop, and the limits differ between them. These questions point to the right environment for a big workbook.

**Is the file too large for the browser?** A workbook opened in a browser can be up to 100 MB, and the ceiling depends on your subscription. Open anything larger in Excel on the desktop.

**Will the task move a lot of data at once?** Excel on the web caps one request at 5 MB. Large reads and large writes by Claude can fail there for that reason.

**Will individual steps be slow?** Claude waits a limited time for Office to finish each step before reporting a timeout. For steps such as writing cells, the wait is 2 minutes on the web and 5 minutes on the desktop. Steps where Claude runs code have a 90-second wait.

**Is the desktop installation 32-bit or 64-bit?** On 64-bit Windows, 32-bit Excel can use up to 4 GB of memory. Large workbooks call for 64-bit Office.

**Does one range exceed 5,000,000 cells?** That number is the most Office reads from a single range, and a read that asks for more can fail. A sheet holding more than 5 million cells is over the limit for one Office read. This limit belongs to Office range reads and is separate from the 5 MB request cap on the web.

For a workbook above the browser's size ceiling, or one whose large reads and writes fail on the web, the fitting setup is Excel on the desktop with 64-bit Office.